Before approving a new add-on for the operations team, an IT administrator at a bottling plant wants a plain inventory of what it installs and whether any part of it talks to an outside system.

For the Timebase Historian plugin in the Claude marketplace, the answer is one component and six skills. The component is named Historian, and the listing marks it with the note "Sends data to another service." The six skills are:

- analyze-history
- connect
- find-tags
- manage-tags
- tag-naming
- write-values

Between them, the skills cover reading process history, setting up the connection from Claude Code, looking up datasets and tags, creating and editing them, handling industrial tag names, and entering values. The administrator records the Historian component's note about sending data to another service alongside the list of six skill names.